Suppose a service holds saved conversations from account A and account B, which are not linked, and resends all of them through account B. On Claude Haiku 5.5, the `thinking` blocks generated under account A won't work there, because such blocks are limited to the producing account and accounts linked to it. Routing A's conversations through A and B's through B resolves the problem. The practice is to replay each Claude Haiku 5.5 conversation through the account that produced it.